**Are allow and block rules in Claude Tag mirror images? If I give each one just a hostname, do they cover the same traffic?**

They don't, because their defaults differ. In a Claude Tag Bundle, an allow domain entry starts narrow: it permits only `GET`, `HEAD`, and `OPTIONS` requests on port 443. A block domain entry starts wide: it matches every port, every method, and every path on the host.

Wide matching still has a limit. A block entry doesn't stop every way of reaching the host, and opening a page with Claude's fetch tool is one example. Review which requests domain entries don't cover before you rely on a block. Both entry types are created through the Claude Tag API, which is in beta and available only to Claude Enterprise organizations.